The outreach-composer skill in Anthropic's Small Business plugin treats voice fidelity, meaning copy that matches how the owner really writes, as the product itself and not a finishing touch. According to the skill, the single most repeated condition owners set is some version of "without sounding like a bot." Its reasoning is that owners will not send copy that embarrasses them, so a message that reads as generated is worth nothing, no matter how well it is structured.